**Before I kick off the end-to-end suite for the Claude Agent SDK for Python on my own key, how much is this going to cost me?**

According to the README in the repository's `e2e-tests/` directory, the complete suite should cost less than $0.10 to run. It is not free: the tests make actual API calls to Claude, and those calls incur costs based on your Anthropic pricing plan. The README says that each test typically uses 1-3 API calls, and that the tests use simple prompts to minimize token usage. The $0.10 figure is the README's stated expectation for a run of the complete suite.